Anthropic can limit service to an end user without stopping it entirely, and the limit lasts until the matter is resolved. On that end user's Claude API user profile, this shows up as an enforcement action whose `type` is `restriction`. An `enac_...` ID identifies it and does not change while it remains open. If the limit will lapse by itself, `expires_at` holds the time; a `null` there means no end date, which is always the case for the `account_compromise` reason.